A paralegal has been handed a proposed name for a skincare range. An exact-spelling lookup won't satisfy the attorney, who also wants marks that sound alike, anything filed by one particular competitor, and results from several countries.

According to its listing in the Claude marketplace, the Clarivate IPOne CompuMark Trademark MCP server combines broad jurisdiction coverage with flexible search options. The server is offered through the Clarivate IPOne CompuMark Trademarks plugin, which can be added to Claude. Six kinds of search are named: mark names, phonetic variations, applicants, classes, goods and services, and filing details.

For this assignment, the paralegal would search mark names for the proposed word, phonetic variations for the sound-alikes, and applicants for the competitor's filings. Classes, goods and services, and filing details are further options for focusing on skincare records.